# How to clear `variable_off` and `betas_off` on a self-hosted Claude Code runner

This procedure is for operators of Claude Code self-hosted environments (public beta, Team and Enterprise plans) running v2.1.341 or later on the runner and in the session. It applies when a test session in auto mode leaves an `auto mode server check` line in the runner's log that ends `off reason=variable_off` or `off reason=betas_off`. Any `off` ending means at least one model request missed auto mode's server-side classifier review. The exact wording of the line may change between releases.

1. **Match the reason to its variable.** `variable_off` goes with `CLAUDE_CODE_AUTO_MODE_SERVER`. `betas_off` goes with `CLAUDE_CODE_DISABLE_EXPERIMENTAL_BETAS`.
2. **Fix the proxy or gateway before touching the variable.** If you turned `CLAUDE_CODE_AUTO_MODE_SERVER` off because of a proxy or gateway, have it pass the review through first. For `betas_off`, wait until the proxy or gateway accepts beta features.
3. **Find where the variable is set.** For `CLAUDE_CODE_AUTO_MODE_SERVER`, likely places are your wrapper script, the runner's environment variables, and the `env` setting. If the reason is `betas_off` and `CLAUDE_CODE_DISABLE_EXPERIMENTAL_BETAS` isn't set anywhere, there is nothing to remove, so report an issue.
4. **Remove it on the test runner first.** This is the single runner in your test environment, set up like the ones in your fleet.
5. **Restart that runner and test in a new session.** At claude.ai/code, start a session in the test environment, select **Auto** in the mode dropdown, and ask Claude to run a command that writes a file:

```bash
touch /tmp/auto-mode-check
```

Search the runner's stdout or `--log-file` file again. If each matching line for the new session ends in `on`, the session reports that the review reached it.